No numbers or options have to be chosen before trying compaction from Go. This beta Claude API feature can be switched on with an edit struct that has none of its fields filled in, as long as the `compact-2026-01-12` beta accompanies it on the request. In the Anthropic Go SDK, that empty value is `&anthropic.BetaCompact20260112EditParam{}`, assigned to `OfCompact20260112` in the `Edits` list.

```go
params.Betas = []anthropic.AnthropicBeta{"compact-2026-01-12"}
params.ContextManagement = anthropic.BetaContextManagementConfigParam{
    Edits: []anthropic.BetaContextManagementConfigEditUnionParam{{OfCompact20260112: &anthropic.BetaCompact20260112EditParam{}}},
}
```